**Which roles go with this connector?**

Ingrid manages systems for a research nonprofit. Before she reorganizes access roles, she wants to know which of them are tied to one particular integration. Her draft script loops over every role in the organization and tries to work out the link from that side.

She can start from the connector instead. The Anthropic TypeScript SDK has a beta method, `client.beta.organization.connectors.rbacRoles.list`, that lists the RBAC (role-based access control) roles for a given connector:

```ts
const roles = await client.beta.organization.connectors.rbacRoles.list(connectorID, { ...params });
```

The request is GET /v1/organizations/connectors/{connector_id}/rbac_roles, and it returns a `BetaConnectorRBACRolesPageCursor`. The positional argument is the connector ID, not a role ID. This method is separate from `client.beta.organization.rbacRoles.list`, which calls GET /v1/organizations/rbac_roles. In the code, `client` is the SDK client and `params` stands for the request's parameters.